**Building a workflow from a slash command plus agents, skills and hooks**

A Claude Code plugin author who wants a slash command to do more than run a single prompt can connect it to three other kinds of plugin component. Agents take on complex tasks, skills supply specialized knowledge, and hooks execute automatically on tool events. Tying a command to these parts is presented as a way to build powerful workflows. The guidance comes from command-development, a skill in the plugin-dev plugin, which is kept in the anthropics/claude-plugins-official repository on GitHub.